A developer building a language-tutoring app loads lesson prompts from a Model Context Protocol (MCP) server and sends them to Claude. Most lessons go through, but one that includes a spoken pronunciation clip crashes his Python code before the request is made.

```python
from anthropic.lib.tools.mcp import mcp_message

prompt = await mcp_client.get_prompt(name="my-prompt")
messages = [mcp_message(m) for m in prompt.messages]
```

The exception is `UnsupportedMCPValueError`. The Anthropic Python SDK's MCP helpers convert MCP types into Anthropic API types, and the conversion functions raise this error when an MCP value cannot be turned into a format the Claude API supports. Audio is one example of an unsupported content type, and an unsupported MIME type triggers the same error. He can catch `UnsupportedMCPValueError` around the conversion and skip such lessons. These helpers require `pip install anthropic[mcp]` and Python 3.10+.